To shut off one Microsoft 365 tool in Claude, such as email search, mark it **Blocked**. For tools that make changes, **Needs approval** is the choice when you want to approve each one, though the **Auto** permission mode can bypass the prompt. A tool on **Always allow**, an option that isn't available everywhere, stays usable without a prompt until you switch it back to **Needs approval**. These choices are under **Tool permissions**, reached by opening claude.ai/customize/connectors/yours and selecting **Microsoft 365**.